The Secrets Manager trust domain endpoint gives you the issuer URL needed to federate Idira Secure Workload Access (SWA) to the Claude API. Replace `acme` with your tenant subdomain and `prod.example.com` with your trust domain name, and set `TOKEN` to a Secrets Manager access token.

```bash
curl -sS "https://acme.secretsmgr.cyberark.cloud/api/swa/trust-domains/prod.example.com" \
  -H "Authorization: Token token=\"$TOKEN\"" \
  -H "Accept: application/x.secretsmgr.v2+json"
```

Read `jwt.discovery_endpoints.oidc_discovery_url` in the response, then remove `/.well-known/openid-configuration` from its end. What remains is the issuer URL.